**Q: I set a short `cleanupPeriodDays` in one repo's settings, expecting Claude Code to clear old sessions sooner everywhere. My other projects still keep theirs as long as before. What did I miss?**

The value is in the wrong file for that goal. Claude Code 2.1.361 (January 6, 2027) changed the setting so that a shorter `cleanupPeriodDays` in a project's settings no longer shortens how long other projects' sessions are kept. Your expectation matches the behavior before that release.

To shorten the period for all projects, set `cleanupPeriodDays` in this file instead:

```
~/.claude/settings.json
```

A shorter value left in a single project's settings won't affect the sessions of your other projects.